# Why long conversations on Claude Fable 5.1 are built by appending

Prompt caching lets a request reuse input at a reduced rate, called a cache read. On September 1, 2026, that rate was set at $0.25 USD per million tokens for Claude Fable 5.1 and Claude Mythos 5.1, or 0.025x base input. The $10 / $50 USD per MTok price carried over from Claude Fable 5, and cache writes did not change. The figure belongs to these two models, since cache read prices differ by model. An agent on Claude Fable 5.1 that reads 400,000 cached tokens 50 times reads 20 million tokens for $5.

A second reason to leave history alone arrived the same day. When a thinking block is replayed to Claude Fable 5.1, the API verifies that `system`, `tools`, and earlier messages are unchanged. Accounts that are new on or after August 31, 2026 get a 400 error otherwise. Amazon Bedrock and Claude Models on Google Cloud (Google managed) date an account by its first use of any Claude model there.

Two betas work by adding a `role: "system"` message inside `messages`.

*Per-message effort* places `output_config.effort` on that message. Effort changes for later turns while the prompt cache is preserved. It requires the `mid-conversation-output-config-2026-07-01` header and covered Claude Fable 5.1, Claude Mythos 5.1, and Claude Opus 5, first on the Claude API and from September 3, 2026 on Google Cloud.

*Turn-scoped system messages* handle one-turn reminders under the `mid-conversation-system-clear-at-2026-08-21` header:

```json
{"role": "system", "content": "Run the tests before replying.", "clear_at": "next_user_message"}
```

This message renders for the current turn only. It then remains in the history at no token cost, so such reminders do not pile up, and they invalidate neither the cache nor later thinking blocks.